**Three full passes: who needs them and what counts**

Three full passes is the evidence level for the two results and the baseline in a measured latency search on a Claude API workload. A full pass covers the whole eval, less any tasks set aside, and the baseline is the current setup. The final re-run supplies one of the three. A pass run while removing kept changes one at a time also counts, and it counts for each configuration that took part in it. Other configurations are allowed to remain at one pass.